Rule R3 of the `k12-lesson-differentiation` science reference, from the anthropics/k12-teacher-skills repository, calls the sensemaking conflict non-negotiable. The sensemaking conflict is the cognitive conflict between a student's prior conception and what the student observes. Claude is told not to smooth it over for below-level students, and to help them name it with the frame "I thought ____ but I observed ____. Now I think ____."